**We run the Claude apps gateway for our engineers and would love to show a short message when they sign in, something like who to contact for help. Is there a place for that?**

Use the `login_notice` setting, which Claude Code 2.1.319 (November 6, 2026) added to the Claude apps gateway. It holds a message that you, as the gateway's operator, define. That message appears in two places: on the gateway's browser verification page, and on Claude Code's sign-in screen. Your engineers would therefore see your contact note both in the browser and in Claude Code. The `login_notice` setting is optional, so a gateway doesn't need one to run.